**What to store when a conversation with Claude includes reasoning**

An application that continues a conversation through the Claude API needs to keep the reasoning content from earlier assistant turns and resend it unchanged. Editing a block, reordering it, or dropping it from a run of blocks causes a 400 `invalid_request_error`, and so does a signature that was shortened, altered or left empty. In a stream, the `signature_delta` event has to be retained. Visible text, when there is any, is a summary of the reasoning. This content comes in two block types, `thinking` and `redacted_thinking`.